**Q: Org icon changed. Which compliance activity type do I filter on?**

There are two in the Compliance API activity feed, `GET /v1/compliance/activities`. Use `organization_icon_updated` for a custom icon that was uploaded or replaced, and `organization_icon_deleted` for a custom icon that was deleted. Uploads and replacements share the first type, so a brand-new icon and a swapped one both show up as `organization_icon_updated`.

If you don't know which happened, ask for both:

```
GET /v1/compliance/activities?activity_types[]=organization_icon_updated&activity_types[]=organization_icon_deleted
```

Both objects carry an `actor`, plus optional `id`, `created_at`, `organization_id` and `organization_uuid` fields. Note that `activity_types[]` cannot be combined with `exclude_activity_types[]` in one request.